**Why a background process is cut off in CI but not on your own machine**

A watch build that Claude Code runs in the background can stay up with no time limit while you work locally in a terminal, in the desktop app, or in the VS Code extension. The same kind of command is time-limited when the session runs unattended, as in a CI job, a cloud session, an Agent SDK application, or a non-interactive run with `-p`. This rule is Claude Code's time limit for background commands, and it covers both Bash and PowerShell commands in those unattended sessions.